**Q: Quick check: joining and leaving a Zoom Team Chat channel use the same URL, with only the HTTP method changing?**

That's right. Both Zoom Team Chat API operations use the path `/chat/channels/{channelId}/members/me`, and the method decides the action. POST joins the channel, with the operation ID `joinChannel`. DELETE leaves the channel, with the operation ID `leaveChannel`.

```
POST   /chat/channels/{channelId}/members/me
DELETE /chat/channels/{channelId}/members/me
```

The Team Chat reference in the partner-built Zoom plugin for Claude (anthropics/knowledge-work-plugins) lists the pair under the Chat Channels tag, with the summaries "Join a channel" and "Leave a channel". The final segment is the literal word `me`, and `{channelId}` is the only placeholder to fill in.